**Q: Can I just empty `networkPolicy.egress.mcpServers` once the Anthropic rule points at the forward proxy? Running Helm install of a Claude Enterprise MCP tunnel.**

No. Take out one thing, the forward proxy's entry, and leave every other entry in `networkPolicy.egress.mcpServers` where it is. The forward proxy was listed there temporarily. By this stage, `networkPolicy.egress.anthropic` in `values.yaml` holds its IP ranges and port.

This removal belongs to the change that ends the pods' direct route to Anthropic, so it has a precondition: the tunnel client's `doctor` command must already show that each pod uses the forward proxy. After the edit, apply the change to the running tunnel stack.